Announcements, Tab order, keyboard traps and unnamed fields are what a user sees when Accessfy shows how a screen reader moves through a page. In Claude, that view comes from the Accessfy Accessibility Checker – WCAG 2.2 plugin, available in the Claude marketplace, through this slash command:

```
/sr
```